**Opting in to server review of auto mode actions**

Some Claude Code sessions connected directly to the Anthropic API don't yet have the server checking their auto mode actions. You can switch that review on yourself, subject to two conditions. Claude Code must be v2.1.281 or later for a direct connection, and `CLAUDE_CODE_DISABLE_EXPERIMENTAL_BETAS=1` must not be holding server review off. With both met, the variable to set to `1` is `CLAUDE_CODE_AUTO_MODE_SERVER`:

```bash
export CLAUDE_CODE_AUTO_MODE_SERVER=1
```